The error type `memory_path_conflict_error`, sent with HTTP `409`, reports that a path in a Claude Managed Agents memory store (public beta) is already occupied. A memory store holds text files called memories, each addressed by a `path`. Two Python SDK calls under `client.beta.memory_stores` can trigger it. `memories.create` returns it when the requested `path` is taken, and that error carries `conflicting_memory_id`. `memories.update` returns the same error when a rename points at a path that another memory holds.